**Q: If an invention looks clean on the legal screens, I assume the invention-intake skill won't decline it just for being outside our focus. Right?**

Not right. The strategic-value screen of the invention-intake skill, in the ip-legal plugin of Anthropic's claude-for-legal repository, checks whether the technology area is on the company's list of tech areas of interest in the practice profile, the company-specific configuration that the plugin reads. If the area is not listed, the skill says the result is "often a decline regardless of doctrine." The same screen also sorts technology into core and peripheral. Core technology is part of the product's differentiation and is worth more, while peripheral technology is incidental to a side feature.